**Reference: Tools in the Epiq Discover Listing for Claude**

The Epiq Discover listing in the Claude marketplace names tools for working with the Epiq Discover eDiscovery platform. The table groups them by the kind of object they address.

| Group | Tools |
|---|---|
| Projects, files and folders | `list_projects`, `create_project`, `get_project_overview`, `list_custodians_and_sources`, `list_fields`, `browse_files`, `manage_files`, `manage_folders`, `delete_file` |
| Documents, analysis and reports | `get_document`, `get_document_history`, `download_document`, `analyze_domains`, `assess_data`, `export_data_assessment`, `generate_report` |
| Jobs, productions, searches and coding | `get_jobs`, `manage_job`, `list_job_templates`, `create_production`, `list_productions`, `manage_saved_searches`, `list_tags`, `manage_coding_forms` |

**Tools that need human approval**

Four tools are classed as destructive, and each requires approval from a human:

- `create_project`
- `run_document_action`
- `create_production`
- `delete_file`

The destructive label covers more than deletion. Two of the four, `create_project` and `create_production`, create something, and they still wait on a person's approval. Only `delete_file` removes something by its name.

Compared with the table, the approval list touches two of the three groups. The projects, files and folders group contains `create_project` and `delete_file`, while the jobs, productions, searches and coding group contains `create_production`. None of the seven tools in the documents, analysis and reports row appears among the four destructive tools. Tools whose names begin with `manage_`, such as `manage_files`, `manage_folders`, `manage_job`, `manage_saved_searches` and `manage_coding_forms`, are likewise not among the four named as destructive.